A wholesale florist reorders stems every dawn by logging in to several growers' websites by hand. Her developer wants Claude to do the clicking inside the shop's own web browser, and the shop's account is on Amazon Bedrock with Claude Mythos 5.2.

Anthropic offers SDK classes that connect browser use or computer use to your own browser or desktop, which matches the goal. The model and platform pairing is the problem. Anthropic's docs list neither Claude Mythos 5.2 nor Claude Fable 5.2 on Bedrock for these SDK classes, so he should not rely on them here. The warning covers the browser variant and the desktop variant alike.

Bedrock serves both models on `bedrock-runtime` only, so a general statement about Bedrock doesn't override this. His options are to look at the first-party Claude API surface for the reordering job or choose a different approach.